**`usage.speed` in Claude API fallback responses**

`usage.speed` is the response field that shows which speed a Claude API request ran at, including a request that uses fallback to move from a refusing model to another one. Streaming limits what it can tell you. In a stream, `usage.speed` keeps the value from the first event, and no field shows the speed of a fallback model that takes over later.